**Incident review: a skipped branch after the move to `anthropic` Python SDK 1.x**

**What happened.** An order-intake service stopped extracting orders after its SDK upgrade from 0.x to 1.x. The service opens some streams with the `client.messages.stream()` helper and sent them through this test before reading the result:

```python
if isinstance(stream, anthropic.Stream):
    ...  # read the order
```

**Cause.** On 0.x, a compatibility shim made that check true for helper objects and emitted a `DeprecationWarning`. Version 1.x dropped the shim along with the warning. The check now returns `False` for helper objects, as does the `AsyncStream` version, so the branch never ran.

**Background.** The SDK has two families of stream type. `anthropic.Stream` and `AsyncStream` describe a raw `create(stream=True)` stream. `anthropic.lib.streaming.MessageStream` and `AsyncMessageStream` describe what the helper produces. The service's streams belonged to the second family.

**Fix.** The check now names `MessageStream`. One remaining `Stream` check was kept because its value really is a raw stream.

**Related finding.** A batch script called `client.messages.parse(..., output_format=Order, stream=True)`, where `Order` is a Pydantic model describing the structured output. That `stream` argument never streamed anything, and 1.x removed it from `messages.parse` and `beta.messages.parse`. The streaming helper accepts the same structured-output types, so the script became:

```python
with client.messages.stream(..., output_format=Order) as stream:
    message = stream.get_final_message()
if message.stop_reason != "end_turn":
    raise RuntimeError(f"No structured output: {message.stop_reason}")
order = message.parsed_output
```

The parsed `Order` is read from `message.parsed_output` on the final message. The `stop_reason` test comes first, so a reply that ended for any reason other than `"end_turn"` raises an error that names the reason.